**Can I use one flat caching multiplier in my forecast across all effort levels?**

A flat number would misprice some settings, because the payoff from prompt caching grew with effort in Anthropic's measurements on 478 SWE-bench Pro coding problems. The factor below is the cost without caching divided by the cost as a customer's organization is metered.

| Model | Effort | Factor |
| --- | --- | --- |
| Claude Opus 5.5 | `low` | 2.4 |
| Claude Opus 5.5 | `high` | 3.8 |
| Claude Opus 5.5 | `xhigh` | 5.4 |
| Claude Sonnet 5.5 | `medium` | 2.4 |
| Claude Sonnet 5.5 | `high` | 3.1 |

The `xhigh` figure rests on one run. The Claude Sonnet 5.5 rows assume cache reads at $0.10 USD per million tokens.